**Forecast periods as text and as data in a Ruby MCP tool**

Readable blocks separated by `"\n---\n"`, one per forecast period, make up the text that the model gets from the Ruby weather server in the Model Context Protocol (MCP) tutorial. Applications get the same forecast as JSON: `latitude` and `longitude`, plus a `periods` array whose entries carry the fields `name`, `temperature`, `temperature_unit`, `wind_speed`, `wind_direction` and `detailed_forecast`. The tool producing both is `get_forecast`, which assembles its text as follows:

```ruby
text = forecast[:periods].map do |period|
  <<~FORECAST.chomp
    #{period[:name]}:
    Temperature: #{period[:temperature]}°#{period[:temperature_unit]}
    Wind: #{period[:wind_speed]} #{period[:wind_direction]}
    Forecast: #{period[:detailed_forecast]}
  FORECAST
end.join("\n---\n")
```